`Fallbacks` and `BetaRefusalFallbackHandler` are the two refusal fallback mechanisms in the Anthropic C# SDK. Each lets another model serve a declined request, and the platform determines which one applies.

- The server-side `Fallbacks` request parameter (beta) is documented only for the Claude API and Claude Models on Google Cloud (Anthropic managed). This holds for its `"default"` form and its array form alike.
- `BetaRefusalFallbackHandler` covers every other platform and goes in the `Handlers` of that platform's client.

One exception applies: a `claude-sonnet-5-5` request that sends `between_tools` cannot use the handler.